Short-lived tokens are the recommended way to sign Zoom Meeting SDK JWTs (JSON Web Tokens), according to the Zoom plugin's Meeting SDK authorization reference, which recommends them for security. It computes the two timestamps like this:

```javascript
const iat = Math.floor(Date.now() / 1000) - 7200; // 2 hours in the past
const exp = Math.floor(Date.now() / 1000) + 10;   // 10 seconds from now
```

Here `iat` is the issued-at timestamp and `exp` is the expiration timestamp. The token expiration claim, `tokenExp`, receives the same value as `exp`.